**Q: Claude Enterprise MCP tunnel, Helm, network with a forward proxy. Where does the proxy address go in `values.yaml`?**

It goes in two places, because the setup component and the tunnel client each need the `HTTPS_PROXY` environment variable. Add the same entry under `setup.extraEnv` and under `tunnel.client.extraEnv`:

```yaml
setup:
  extraEnv:
    - {name: HTTPS_PROXY, value: "http://proxy.example.corp:3128"}
tunnel:
  client:
    extraEnv:
      - {name: HTTPS_PROXY, value: "http://proxy.example.corp:3128"}
```

Swap in your own forward proxy's host and port, and keep the `http://` prefix. Merge these lines into the file you already have. Your `values.yaml` contains a `tunnel` key for the tunnel ID and domain, so put `client` under that key and don't write `tunnel` a second time.